The Claude Enterprise Analytics API returns token usage and USD cost through endpoints announced in public beta on May 7, 2026. According to Anthropic, this lets an organization track its spend beyond dashboards, CSV exports and the monthly bill. Anthropic names three destinations for the data: chargeback, the organization's own business intelligence (BI) tools, and invoice reconciliation.